To free space on a Linux research server, a systems administrator plans to delete each user's `~/.claude-science/` folder. Projects were redirected to another disk months ago, so she figures the home folder is disposable.

For the now-closed Claude Science desktop app, that folder is the default data folder (`%USERPROFILE%\.claude-science\` on Windows), and wiping it does more than she expects. The member is signed out, their environments are deleted, and any work stored there is lost, including work created before the separate data directory was set. On Windows and Linux, the wipe also makes custom connectors' sign-ins and the keys and tokens saved under **Settings > Credentials** unreadable, wherever the data directory is. Before deleting, she should have members add their work to Claude at claude.ai/move-claude-science and copy any other files they need.